**Why a fixed callback port can break MCP sign-in**

Signing in to a remote MCP server over OAuth requires Claude Code to listen locally for the sign-in callback. With no port specified, it chooses an available one. Pinning the port, whether by `--callback-port` or by the `MCP_OAUTH_CALLBACK_PORT` variable, removes that choice, and this accounts for most port conflicts. If some other process already occupies the port, the sign-in fails and Claude Code reports `OAuth callback port <port> is already in use — another process may be holding it`.